Shorter underwriting turnaround and better coverage ratios are the outcomes Anthropic says Claude can deliver for retail and commercial banks, whose teams spend the majority of their time on documents in standard formats. Three example jobs are given: deal origination pitches, lookup of branch policies and procedures for frontline staff, and branch P&L reporting. They are offered as illustrations, not a full list, in the guide "Claude for the financial industry."